**Introduction to evals**

"Introduction to evals" is a Claude Academy course listed on the Claude Platform page at academy.claude.com/products/platform. It has 4 lessons and 1 quiz. The course sits in the "Learn more" group, next to courses such as "Tool use with the Messages API" and "Model Context Protocol: Advanced topics". Claude Platform is Anthropic's offering for building Claude into products.